After handing off a bug, Rafael tends to ping whoever took it every half hour to ask how far along they are. He runs customer support for a scheduling app, and customers keep asking him for news.

When Claude Tag is asked to fix a bug in a thread, he doesn't need to ask. Claude's first reply is a checklist, and it updates that checklist as it works. Rafael or anyone else on the team can open the thread and see Claude's progress there. When Claude finishes, it posts a message in the thread. The fix arrives as a draft pull request, so it isn't live at that point: an engineer still decides whether it merges.